The Exploit Prediction Scoring System (EPSS) provides a daily-updated probability that a given Common Vulnerability and Exposure (CVE) will be exploited in the next 30 days. In "Preparing your security program for AI-accelerated offense," Anthropic recommends patching the CISA Known Exploited Vulnerabilities (KEV) list first and then everything above a chosen EPSS threshold. Anthropic says this order helps turn thousands of open CVEs into a manageable queue.